**Briefing: scope, posture and matter handling in vendor-ai-review**

**What it is.** The ai-governance-legal plugin, published in Anthropic's GitHub repository anthropics/claude-for-legal, includes vendor-ai-review. The skill holds a vendor's agreement, addendum or terms-of-service AI provisions up against a team's governance positions, flagging training on data, liability, model changes and AI policy consistency.

**Whose side it takes.** The review is always done for the deployer or buyer looking at the vendor's terms. The skill sets this against a review of a DPA (the agreement governing data protection obligations), where a controller/processor question arises. In a vendor AI review the direction never flips.

**What it examines.** The skill's steps list nine terms:

- training on data
- confidentiality of inputs
- model changes
- output IP
- liability
- incident notification
- human review rights
- use restrictions
- audit rights

**Which context it uses.** The skill checks `## Matter workspaces` in the practice-level CLAUDE.md, a setting for keeping context and outputs by matter. In-house users have it disabled by default, so the review draws on practice-level context. If it is enabled and no matter is active, Claude is to ask the user to run `/ai-governance-legal:matter-workspace switch <slug>` or say `practice-level`. When a matter is active, Claude is to load its `matter.md` for matter-specific context and overrides and write outputs to this folder:

```
~/.claude/plugins/config/claude-for-legal/ai-governance-legal/matters/<matter-slug>/
```

Files belonging to another matter are never to be read unless `Cross-matter context` is `on`.